The Pricing page of the Claude Platform documentation publishes current Claude API prices. Its figures are expressed per million tokens, for input and for output. The page lives at `https://platform.claude.com/docs/en/about-claude/pricing.md`, and because the address ends in `.md`, fetching it with `curl` or a web fetch tool returns Markdown.